Threshold compaction on the Messages API summarizes the conversation at the first request whose whole prompt has reached the trigger, the configured token count. In Anthropic's measurement on Claude Haiku 5.5, that count included the system prompt, cache reads, and cache writes. Three additional sessions with a 22,000-token system prompt and a 50,000-token trigger showed that the system prompt counts toward the total.